**`ANTHROPIC_BASE_URL` in Claude Code**

`ANTHROPIC_BASE_URL` is the variable that points Claude Code at an LLM gateway, the service an organization runs between Claude Code and its model provider. With the variable set to the gateway's URL, Claude Code's requests route through that gateway. The variable decides where requests go, not how they authenticate. On its own, without a gateway credential or company sign-in, it leaves a saved claude.ai login as the active credential.